**`terraform destroy` on an EFS storage setup**

`terraform destroy`, run without `-target` against the Terraform setup for a customer-owned Amazon S3 bucket in Enterprise Frontier Safeguards (EFS, beta), fails and destroys nothing. The cause is `prevent_destroy`, which is set on the key, the bucket, the bucket's settings and its bucket policy. To remove Anthropic's access, use the removal command from the Terraform file's header, which is meant to remove only the bucket's roles and their policies.